**One shared tool library, two code execution versions**

Two services can share a set of Claude API tool definitions for programmatic tool calling even when one declares `code_execution_20260120` and the other declares `code_execution_20260521`. Neither needs its own copy of the definitions. Whichever of these two versions a request uses, it satisfies tools that name either one as a caller. The reason is that `allowed_callers` accepts both strings interchangeably. A shared definition can therefore keep a single line such as:

```json
"allowed_callers": ["code_execution_20260120"]
```